**What's the point of fetching past events when my Go client rejoins a Claude Managed Agents session? I only care about what happens next.**

The listing serves deduplication. You collect the ID of every past event so that your live loop can skip any it meets again. With the stream from `StreamEvents` already open and buffering, build the set:

```go
seenEventIDs := map[string]struct{}{}
history := client.Beta.Sessions.Events.ListAutoPaging(ctx, session.ID, anthropic.BetaSessionEventListParams{})
for history.Next() {
    seenEventIDs[history.Current().ID] = struct{}{}
}
if err := history.Err(); err != nil {
    panic(err)
}
```

Each `history.Current().ID` becomes a key in the `map[string]struct{}`. Check `history.Err()` before tailing starts. The history matters for a second reason too: it may hold an `ask` call, one paused for your decision, with no confirmation and no result, and you still have to answer it.